The component video-to-text is one of two included in Pagespool's Video to Text plugin in the Claude marketplace. It is meant for use when somebody wants the words of a recording as text. The recording can be a video file or an audio file, either attached or linked. Its output is a clean transcript with times and speakers, or subtitles in SRT format.